Questions about a central bank's policy rate, CPI/inflation, GDP, jobs data, bond yields or commodities are meant to go to FXMacroData tools when Claude has the FXMacroData plugin. The same applies to currency pairs, foreign exchange (FX) spot rates, FX sessions, COT (Commitments of Traders) positioning and economic release calendars. The instruction to use those tools for such topics comes from the plugin's skill named fxmacrodata.